**Caching in the WebFetch domain safety check**

The WebFetch domain safety check in Claude Code, which compares a requested hostname with Anthropic's safety blocklist before a fetch, treats its results differently depending on the outcome. A hostname that passes is cached for five minutes. A hostname that was blocked, or whose check failed, is checked again on the next request.